Firms with strict data-residency or entitlement requirements have reason, Anthropic says, to care whether Claude works from an uploaded copy of data or queries the provider's system directly. Direct querying is made possible by an open standard called the Model Context Protocol, or MCP. The building blocks that use this standard to link Claude with a specific data source are MCP Connectors.